The working folder in Claude Cowork is a folder on the user's computer, added from the message box in the Claude desktop app. Claude reads every file it contains, including Word docs, Excel files, PDFs, PowerPoints and whatever else is there. Finished outputs are saved back to that same location. Because the folder is where the work lives, choosing it is the single most important setup choice for each new Cowork task.